The sales-setup component of the Zapier for Sales plugin for Claude sets up Zapier for a sales rep or a team. It applies to reps and teams on Follow Up Boss, Salesforce, HubSpot, Pipedrive or Close. Setup consists of connecting the CRM (customer relationship management system), the phone and the calendar, after which the component shows today's leads or bookings.